Which organization should apply is a question to settle in advance when a company has two or more Claude organizations. The choice comes before anyone opens the link that a software vendor provides for Anthropic's Verification Portal. Only one application is filed, on behalf of the entire company, and this holds both for companies seeking the data retention exemption on their requests through the vendor and for those seeking Enterprise Frontier Safeguards, a program that is in beta.